**Single-shot `query()` and cap errors in the Claude Agent SDK**

Single-shot `query()`, a call given one prompt instead of streaming input, reports a cap in two steps in the Claude Agent SDK. It first yields the result message for the turn cap (`error_max_turns`) or the spend cap (`error_max_budget_usd`), and then it raises. Wrap the loop in a try block so your program can continue past the error.

```typescript
import { query } from "@anthropic-ai/claude-agent-sdk";

try {
  for await (const message of query({
    prompt: "Summarize the open TODOs in this repo",
    options: { maxTurns: 8 },
  })) {
    if (message.type === "result") console.log(message.subtype);
  }
} catch (error) {
  console.error(error);
}
```